`prefix_mismatch_behavior`, `input_transformations` and `block_binding` are beta Claude API fields tied to the preserved-thinking prefix check. The first chooses how a mismatched thinking block is handled, the second lists dropped blocks, and the third is the object containing the first. The Java and PHP SDKs name them `prefixMismatchBehavior`, `inputTransformations` and `blockBinding`. In the C# and Go SDKs they're `PrefixMismatchBehavior`, `InputTransformations` and `BlockBinding`.